**Why a new background session can't use the current session's API key**

When you try to start a background session in Claude Code, the API key of the session you are in may be unavailable to it. One cause involves bare mode: the background session would not run as `--bare`, which leaves it unable to use that key. Claude Code reports this cause with the following words:

```text
a background session started from here isn't --bare, so it can't use this session's API key
```